**`BetaSelfHostedWork` fields a launcher reads**

`BetaSelfHostedWork`, imported from `anthropic.types.beta.environments`, is the type of each item that the Python SDK poller claims in self-hosted Claude Managed Agents (beta). Three of its values become variables for the session's sandbox:

```python
env = os.environ | {
    "ANTHROPIC_WORK_ID": work.id,
    "ANTHROPIC_SESSION_ID": work.data.id,
    "ANTHROPIC_WORK_SECRET": work.secret or "",
}
```

The launcher forwards those three by name, together with `ANTHROPIC_ENVIRONMENT_ID` and, only when the host has it set, `ANTHROPIC_BASE_URL`. The environment key and your API key are never forwarded.